**Comparison: three lists in the AWS Data Analytics plugin's Claude marketplace listing**

The Claude marketplace listing for the AWS Data Analytics plugin names many products and tasks, and they fall into lists that answer different questions.

| Question | What the listing names |
|---|---|
| Which services do the workflows use? | S3 Tables, AWS Glue, Athena, Amazon Redshift, Amazon OpenSearch Service, Amazon MSK, Amazon Managed Service for Apache Flink, Amazon MWAA, Amazon SageMaker Catalog, Amazon EMR |
| Where can data be ingested (brought in) from? | JDBC databases (Oracle, SQL Server, PostgreSQL, MySQL, RDS), Amazon Redshift, Snowflake, BigQuery, DynamoDB |
| Which table and catalog tasks are covered? | Managed Iceberg tables on S3 Tables; AWS Glue Data Catalog inventory and asset discovery |

The ten services in the first row support what the listing calls data lake, analytics, search, streaming, ETL and orchestration workflows, where ETL means extract, transform and load. JDBC, in the second row, is short for Java Database Connectivity, and the listing groups five databases under that label.

Amazon Redshift is the only name shared by the first two rows: the listing presents it both as a service used in workflows and as a place that data is ingested from. Snowflake, BigQuery and DynamoDB are named only as ingestion origins and are absent from the ten workflow services.

The third row overlaps with the first at two points. S3 Tables returns as the home of the managed Iceberg tables, and AWS Glue returns through its Data Catalog, for which the plugin is said to cover inventory and the discovery of assets.